**`ValueError` from the Python Claude SDK stream**

`ValueError` is what the Python Claude SDK raises, from the stream iterator, when tool input streamed with `eager_input_streaming` (no server-side buffering or validation) is JSON it cannot parse at all. Put the entire `with` block inside the handler:

```python
try:
    with client.messages.stream(...) as stream:
        message = stream.get_final_message()
except ValueError:
    ...  # unparseable tool input
```

The SDK tool runners (beta) surface the same parse error from their iteration, so with a runner the loop is what gets wrapped.